**Q: I'm a student starting at our school's clinic this semester. My understanding is that the cold-start interview in the legal-clinic plugin isn't for me to run. Is that right?**

That's right. The cold-start-interview skill in the legal-clinic plugin of Anthropic's claude-for-legal repository is written for the supervising professor. Students don't run it. You onboard with `/ramp`, which reads the clinic context that the professor's setup wrote to the clinic's CLAUDE.md file. If you did start the interview, it would not go far: the skill opens with a supervising-attorney role check and tells Claude to stop and redirect when the user isn't the supervising attorney.